**Pre-upgrade check: does `top_k` survive in `2026-10-21`?**

*Planning to adopt Claude API version `2026-10-21` next sprint. Our wrapper always includes `top_k` and `temperature`. Will they be quietly ignored?*

They won't be ignored; the request will fail. API version `2026-10-21` removes three request parameters: `temperature`, `top_p` and `top_k`. Sending any one of them under that version returns a 400 error. Because the removal belongs to the API version, it holds for every model, and picking a different Claude model won't get around it. Before you switch, change the wrapper so it leaves all three fields out of the request. Anthropic's recommended replacement is to omit them and guide the model's behavior through prompting.